**I assumed you always have to launch the Claude app on an iPhone before you can ask it something. True?**

No. On iOS 18 and above, Claude for iOS includes an App Intent named "Ask Claude", a standalone feature that takes a question or a task without your opening the Claude app. You can reach it from Spotlight search, from Siri, from the Share menu, and from any app that supports iOS intents. Building a shortcut is not required, since the intent works by itself. Messages sent this way do count toward your overall usage limit.